The unified Claude experience, which merges Claude Cowork and chat, reached Enterprise and Team customers after its first rollout to Pro, Max, and Ultra plans. Anthropic added two updates to its September 16, 2026 announcement. The update dated October 23 said the unified experience was generally available for Claude Enterprise, and the update dated November 12 said it was generally available for Claude Team.